**When macOS blocks the terminal from a folder and Claude Code can't read it**

If `ls` answers `Operation not permitted` inside a folder on your Mac, even under `sudo`, the likely cause is macOS denying your terminal app access to that location. This typically affects directories in iCloud Drive, `~/Downloads`, `~/Documents` and `~/Desktop`. Running `claude` from such a folder hits the same restriction, and Claude Code reports that it can't read the current directory, naming the error code `EPERM`.